Step 0 of a preserved-thinking migration opens with a yes-or-no test about the harness, the code that assembles Claude API requests. It asks whether the harness changes earlier turns, the system prompt or the tool list, directly or indirectly. These are the parts that a `thinking` block's `signature` records on preserved-thinking models such as Claude Fable 5.1. A "no" on all three ends the work at once, since there is nothing to migrate.